**Resume and fork in the Claude Agent SDK**

Resume and fork are two ways to build on an existing Claude Agent SDK session. Resuming restores the full context from previous turns, which includes the files that were read, the analysis that was performed and the actions that were taken. Forking creates a branch for trying a different approach, and the original session is left unmodified.